**Q: Code review question: a teammate's tool loop rebuilds Claude's assistant message from selected pieces before the next call. Thinking is on. Should I block the merge?**

Block it if the rebuild changes any thinking. In a tool loop with thinking, the application has blocks to send back to Claude, so return each assistant turn exactly as it came, `redacted_thinking` blocks included. A thinking block that was edited, reordered, or dropped from a run of blocks triggers this 400 error:

```text
messages.{i}.content.{j}: `thinking` or `redacted_thinking` blocks in the latest assistant message cannot be modified. These blocks must remain as they were in the original response.
```

Despite the word `latest`, the faulty block can be in any assistant turn. Returned blocks are one of four topics in thinking with tool use on the Claude API. The others are changes during a turn, tool choice, and where thinking appears.